Five pilot shops run their daily stock notes through a florist-ordering assistant, and the developer fears that submitting the app for approval will cut them off. They are test users: people named on the **Test users** list of a Linked billing app, the Claude Platform OAuth beta feature that charges linked organizations for requests billed to them.

Submitting doesn't disconnect them. Their connections last while the status is **In review**, survive a **Not approved** result, and stay after approval.

The list itself also remains editable for a while. During the review, and after a **Not approved** result, the developer can add a sixth shop or remove one, bearing in mind that removing a test user ends every connection that person approved. After approval, the Claude Console hides the **Test users** list, and **Who can link** reads **Any Claude user**.